**Q: I usually have four terminals and an IDE window running Claude Code on Bedrock. When my credentials expire, will `awsAuthRefresh` fire `aws sso login` in all of them at once?**

No. `awsAuthRefresh` runs your refresh command after the Amazon Bedrock credentials fail a check against STS. When that check fails at the same time in several Claude Code processes that use the same command and credentials, such as separate terminals or IDE windows, one process runs the command. The rest wait for that run and don't start their own. The wait has a limit: a process that has waited 60 seconds with a request pending runs the command itself. To turn this behavior off, set `CLAUDE_CODE_DISABLE_AUTH_REFRESH_LOCK` to `1`.